A board-game rules assistant sends the same long rulebook with every player question. Its developer is moving it to Amazon Bedrock's `bedrock-runtime` endpoint. The old code handled the repeated text with a single `cache_control` field at the top level of the request, and she wonders whether reuse is possible at all after the move.

Prompt caching is supported for Claude on `bedrock-runtime`. Only its automatic form is missing: automatic prompt caching, which is what the top-level `cache_control` field turns on, is not supported on this endpoint. Explicit cache breakpoints, which the developer places in the prompt herself, are the way to cache there.

Her migration takes two edits. She removes the top-level `cache_control` field, then sets an explicit cache breakpoint for the rulebook content.